**When Claude's output looks plainer than expected**

If a Word document, spreadsheet or artifact from Claude seems to lack formatting or design elements, check the file itself before requesting changes. Those elements, along with other features, may already be present in the real file and missing only from the view shown in the conversation. That view is the in-chat preview, and it is a simplified rendering rather than the complete work.